**Q: I learn best by reading working code, and I'd love to poke around before writing anything. Does Zoom publish Windows examples for its Video SDK, and which one should I open first?**

A: Yes. The official sample repository for the Zoom Video SDK for Windows is github.com/zoom/videosdk-windows-rawdata-sample. The Zoom plugin's video-sdk/windows skill says to start with VSDK_SkeletonDemo, a minimal session join. The other samples it lists each cover one capability:

- VSDK_getRawVideo captures YUV420 video frames.
- VSDK_getRawAudio captures PCM audio.
- VSDK_sendRawVideo injects custom video as a virtual camera.
- VSDK_sendRawAudio injects custom audio as a virtual mic.
- VSDK_CloudRecording shows cloud recording control.
- VSDK_CommandChannel shows custom command messaging.
- VSDK_TranscriptionAndTranslation shows live captions.